**How do Claude Code's MCP parameter rules behave when the argument isn't a plain string? Arrays, nested JSON?**

For a deny or ask rule written as `mcp__<server>__<tool>(param:value)`, it depends on what Claude puts in the parameter.

With a list of strings, numbers, or Booleans, the rule applies as soon as any one element matches your value. A rule with `repo:acme-private*` therefore catches a list where only one entry starts with `acme-private`.

With an object, or a list that contains an object, Claude Code applies the rule without comparing against the value you wrote. A deny rule blocks such a call and an ask rule prompts for it, whatever the object holds.

Parameter rules for MCP tools in settings files need Claude Code v2.1.352 or later.